Tomás, an associate new to covering cold-storage logistics, has a folder of market reports and is unsure what his opening description of the business area should include or how long it should run. The report template of the initiating-coverage skill, from the equity-research plugin in Anthropic's anthropics/financial-services GitHub repository, settles both points in its Industry Definition & Market Size part, the first part of the Industry Overview on pages 26-31.

It asks for 2-3 paragraphs covering four topics: the industry's definition and scope, the current market size, historical growth rates, and key trends and drivers. Alongside the text goes a market size chart that shows market growth from the historical period through the projected one. Tomás's finished report has to be a .docx file created with the DOCX skill, with that chart embedded as an image.